For a comprehensive review of a branch or a GitHub pull request, Claude Code 2.1.111 introduced a command whose work happens in the cloud, where multiple agents analyze and critique the code in parallel. The target depends on the argument: a PR number causes that pull request to be fetched and reviewed, and no argument means the current branch. The command is `/ultrareview`, and its pull request form is `/ultrareview <PR#>`.